**If fifty A/B test sessions each use overrides, do I end up with fifty versions cluttering my agent's history?**

You end up with none. In Claude Managed Agents, `agent_with_overrides` is session-local, so it neither modifies the agent resource nor creates an agent version.

```python
session = client.beta.sessions.create(
    agent={
        "type": "agent_with_overrides",
        "id": agent.id,
        "system": None,
    },
    environment_id=environment_id,
)
```

This Python call clears the system prompt for one session only. The `agent` object in the response reflects the configuration after overrides, while its `id` and `version` still identify the base agent. For your test, that response tells you what a session actually ran with and which agent version it started from.